**We have a lot of staff to get onto Claude Enterprise. Do I really have to invite each person by hand?**

No. Manual invitation is one of three user provisioning methods in Claude Enterprise, and it isn't the recommended one.

- **SCIM (System for Cross-domain Identity Management)** is the recommended method. It syncs users automatically from your identity provider (IdP).
- **Just-in-Time (JIT)** provisioning creates each user the first time they log in through single sign-on (SSO). Setup is simple, but you get less control over access.
- **Manual** provisioning means admins send invitations through the Admin Console. It works best for small, controlled pilots.

For a large rollout, start by looking at SCIM, and pick JIT only if simpler setup matters more to you than control over access.